Mods are the only one of Claude Code's four overlapping extension types that can draw in its interface. A mod is JavaScript or TypeScript functions in a plugin, called in Claude Code's own process. The other three can't draw: settings hooks (a shell command, HTTP request, or prompt run on a lifecycle event), skills (a `SKILL.md` file of instructions), and MCP servers (external processes or services that give Claude tools).